**Signing in to an inference gateway through an external identity provider**

An organization can have Claude Desktop on 3P users authenticate with an external OpenID Connect identity provider and present the resulting token to the inference gateway as the Bearer credential. The setting for this, since Claude Desktop 1.6889.0, is the object key `inferenceGatewayOidc` ("Gateway SSO IdP (OIDC)"). Validation is the gateway's job: if it skips the audience (`aud`) check, any token issued in the tenant is accepted. Although now deprecated, with `inferenceIdpOidc` as its replacement, the key still works and has no end date.